**MCP elicitation: handling a refusal**

An elicitation request in the Model Context Protocol (MCP), version `2026-07-28`, is how a server asks the user to decide or supply something while it processes a request. The server should not carry out the action in three cases: the user declines, the user cancels, or the user answers no. The third case arrives as submitted form data. If a travel server's form has a boolean `confirmBooking` field and the user sets it to `false`, the server should leave the trip unbooked even though the form was filled in.